Marek, a procurement specialist, has Claude look through supplier websites for him. Over lunch he asks his IT colleague what gets noted when those sites are screened for danger.

The screening is the site safety check, whose requests come from Claude in Chrome and the built-in browser. In an Enterprise Admin Console deployment of Claude Desktop, Anthropic stores logs of these requests. The logs contain the user's account ID, IP address, the timestamp of the request, and the user's OS/Chrome version.

A second record exists in one case. When a checked site is on Anthropic's site safety list, Anthropic also keeps a separate record that includes the site's host name. That record has no account ID, organization ID, or IP address. Marek's colleague can therefore describe two records, one with account details and one with the listed host name.